Franchise owners sign up for a gym-class booking assistant through a PHP back office, and a newer C# service is taking over some tasks. The team wants both codebases to attach a franchise's own bucket and tie it to that franchise alone.

For Enterprise Frontier Safeguards (EFS) on Claude Platform, the Admin API registers a customer's bucket with `POST /v1/organizations/external_storage`. The field that ties the bucket to one customer is `user_profile_id`, set to that customer's user profile ID. Its spelling differs by SDK language:

| Language | Name |
|---|---|
| PHP | `userProfileID` |
| C# and Go | `UserProfileID` |
| Java | `userProfileId` |
| Python | `user_profile_id` |

Both services must send it in the registration request itself. The profile can't be added after registration, and without it, other customers' data can end up in the franchise's bucket.